When Claude on web or desktop replies in prose although a chart or diagram was the goal, rewording the message so that it names the desired output is the thing to try. "Chart this for me" and "show me a diagram of how this works" are two such rewordings. A text-only answer can happen because custom visuals, Claude's feature for inline diagrams and charts, is in beta, and for the same reason the visuals differ in quality and complexity.